**Q: Is there a simple rule of thumb for running other people's MCP servers on my workstation? Should I put my effort into vetting them or locking them down?**

The rule is to treat a third-party local Model Context Protocol (MCP) server as untrusted code that has exactly the privileges you hand it, and to hand it as few as possible.

Vetting and containment do different jobs, so use both. Vetting, which means checking where the server comes from, reduces the odds of a bad trust decision. Containment decides what a bad decision costs. Vetting can't stand alone, because no check proves what a server will do. Containment is yours to enforce, by running the server in a container, sandbox or VM.